A tax-form walkthrough app changes Claude's instructions as a user moves from one stage to the next. The developer is adding a second cloud platform and worries that some model will hold on to its earlier thinking yet refuse instructions added mid-chat.

Such an instruction is a mid-conversation system message: a `role: "system"` entry in `messages`, which Claude treats as coming from the operator. It lets the top-level system prompt stay the same on every request, as preserved thinking needs.

Only certain platforms and Claude models accept these messages. On the platforms that do, the accepting models include every model with preserved thinking, so a model like Claude Opus 5.5 needs no separate check there. What the developer has to confirm is the platform, plus any other model the app may switch to. On a model that takes no system messages, a one-turn reminder goes in a text block of the user message.